A folder on the user's computer can be the working location for Claude Cowork in the Claude desktop app. Cowork reads what is in the folder and saves new files alongside the existing contents. The user decides how wide the folder is: it can be scoped to one piece of work, or it can be a broader directory that several tasks share.